**Newbie here. I need to look back at chats and session transcripts that already happened in our Claude Enterprise organization. Somebody mentioned Inference hooks. Right tool?**

Use the Compliance API for that. It is the feature for auditing or exporting what occurred afterward: you call Anthropic's API and retrieve chats, files, and session transcripts, along with activity, projects, and users.

Inference hooks do a different job. They act inline, sending governed requests to a server that your organization or its security vendor operates for an allow or deny verdict before inference runs. That server can archive each transcript as it arrives and always return `allow`, as a push-based alternative to polling the Compliance API, but it captures transcripts at request time.